Amara automates developer tooling at a logistics firm. Her Go script needs to read and change the default Claude Code configuration for access groups, and she has been guessing at a group ID such as "default" to pass into the per-group calls.

No ID is involved. The Anthropic Go SDK has a separate beta service, `client.Beta.Organization.ClaudeCode.ManagedSettings.RBACGroupDefault`, for the RBAC (role-based access control) group default managed settings. It offers only `Get` and `Update`:

```go
def := client.Beta.Organization.ClaudeCode.ManagedSettings.RBACGroupDefault
current, err := def.Get(ctx, anthropic.BetaOrganizationClaudeCodeManagedSettingRBACGroupDefaultGetParams{})

var params anthropic.BetaOrganizationClaudeCodeManagedSettingRBACGroupDefaultUpdateParams
// fill params before calling
updated, err := def.Update(ctx, params)
```

`Get` sends GET and `Update` sends POST to /v1/organizations/claude_code/managed_settings/rbac_group_default. Both `current` and `updated` are `*anthropic.BetaClaudeCodeRBACGroupDefaultManagedSettings`. The writing method here is named `Update`, whereas the per-group `RBACGroups` service calls its writing method `Set`.